`Model` in `anthropic.BetaAgentNewParams` selects the model of a Claude Managed Agents agent in the Go SDK. The value is a config struct, `anthropic.BetaManagedAgentsModelConfigParams`, and the model identifier is written in that struct's `ID` field. The following call to the beta method `client.Beta.Agents.New` creates an agent on `claude-opus-5-6`:

```go
agent, err := client.Beta.Agents.New(ctx, anthropic.BetaAgentNewParams{
    Name: "GitHub Assistant",
    Model: anthropic.BetaManagedAgentsModelConfigParams{
        ID: "claude-opus-5-6",
    },
})
```